**Q: My understanding is that Claude Duet stops and checks with me before it deletes something or spends money, and that a sneaky email can't say yes for me. Have I got that right?**

Yes, that is how Anthropic designed it. Before Claude Duet does something like sending a potentially sensitive message, paying for something or deleting anything, it is designed to show you the action, the destination and the content, including every recipient. Then it waits for you to approve. The approval card, the prompt you respond to, sits outside the model, so nothing the agent reads can answer it. One qualification applies: routines that run while you are away won't always ask first.